**I'm new to this. There's a `view` option on the Anthropic Terraform provider's memory data source. What does it change, and what happens if I leave it out?**

The `view` argument of `anthropic_beta_memory` decides whether a `memory` or `memory_version` in the response includes its `content`, meaning its text. It accepts two values, "basic" and "full". With `basic`, `content` comes back as `null`.

If you leave it out, the default depends on the kind of operation. Retrieve operations default to `full`, while list, create and update operations default to `basic`. Choosing `full` also carries a limit: list operations then return at most 20 items per page.

```hcl
data "anthropic_beta_memory" "example" {
  memory_store_id = "memstore_..."
  memory_id       = "mem_..."
  view            = "basic"
}
```